**Q: A colleague said that some Auto mode safety feature in Claude Desktop is going away. Is that true, and does it affect our Bedrock deployment or only certain customers?**

It's true, and it applies to all organizations, including those that run Claude Desktop on 3P with Amazon Bedrock. In Auto mode, a safety check reviews Claude's actions and blocks risky ones, and sessions ask the model provider to do that review. Claude Code, which runs Claude Desktop's sessions, has its own built-in safety check that reviews actions when the provider doesn't.

The built-in check is the part that goes away. It ends on February 16, 2027, at 10 AM Pacific Time (18:00 UTC). Sessions that get the provider's review work as before after that date.